**Do I have to write my own Agent Skill to get Claude working with spreadsheets and slide decks, or does something ready-made exist?**

Ready-made ones exist. Anthropic provides pre-built Agent Skills, which are packaged capabilities Claude uses automatically when relevant, for common document tasks. They cover four formats: PowerPoint, Excel, Word and PDF. Your spreadsheets fall under the Excel Skill and your decks under the PowerPoint Skill.

The pre-built Skills are available on claude.ai, on the Claude API and on some cloud platforms. Note the word "some": availability does not extend to every cloud platform. For expertise outside these document tasks, you can create your own custom Skills.